# Annotated code: a Python helper that logs both request IDs

Every response from Claude Platform on AWS (the Anthropic-operated Claude API, reached through an AWS account) carries two IDs in its headers. This Python SDK helper records both before returning the model's output.

```python
import logging

from anthropic import AnthropicAWS

log = logging.getLogger("claude")
client = AnthropicAWS()


def ask(prompt):
    response = client.messages.with_raw_response.create(
        model="claude-opus-5-6",
        max_tokens=1024,
        messages=[{"role": "user", "content": prompt}],
    )
    log.info(
        "aws_id=%s anthropic_id=%s",
        response.headers.get("x-amzn-requestid"),
        response.headers.get("request-id"),
    )
    message = response.parse()
    return message.content
```

**The client.** `AnthropicAWS` is the Python client specific to this platform, and it is in beta. Code arriving from Amazon Bedrock uses it where it previously had `AnthropicBedrockMantle` (the `bedrock-mantle` integration), or `AnthropicBedrock` or the Bedrock/AWS SDK (the `bedrock-runtime` integration).

**The call.** Going through `with_raw_response` returns an object whose `headers` can be read. Calling `parse()` on that object produces the message, and the output is found in `message.content`.

**The first header.** `x-amzn-requestid` is the AWS request ID and the primary one. AWS CloudTrail indexes it, so it is the value to search for in AWS tooling and to hand to AWS support.

**The second header.** `request-id` is the Anthropic request ID, the secondary one. It goes into conversations with Anthropic support.

**Retention.** Anthropic recommends logging activity over a rolling window of at least 30 days, so that usage patterns are visible and issues can be investigated. Set the retention of this helper's log destination to 30 days or longer to follow that advice.